**Q: I remember Novo Nordisk being one of the examples in Anthropic's guide to AI in life sciences. Is that correct, and who else is in it?**

That's correct. Anthropic's Enterprise AI Transformation Guide for Life Sciences features teams at four organizations: Bluenote, Biomni, FutureHouse, and Novo Nordisk. The guide says that it shares how these teams put AI to work to drive better scientific and regulatory outcomes. Their examples accompany the guide's other material, which covers identifying high-impact use cases across R&D, clinical development, regulatory affairs, and commercial functions, and building business cases that win cross-functional support while meeting compliance requirements.